Defining a "good" output is one of the choices that shape an eval for a Claude-powered application. Others sit beside it: the guardrails worth checking, the origin of the input examples, and the type of grader. Reacting to a concrete proposal is easier than answering an open question, so these decisions arrive as options with a recommendation at the top. That is how the `/claude-api build-eval` command in the `claude-api` skill handles them.